**API process and web apps compared in the commerce-agents examples**

Each example vertical in Anthropic's anthropics/commerce-agents repository, which demonstrates a shopping agent and a merchant agent built on Claude, is split between a server and two frontends.

| | API | Web apps |
|---|---|---|
| Folder | `<vertical>/api/` | `<vertical>/storefront-web/`, `<vertical>/merchant-web/` |
| Framework | FastAPI | Next.js |
| Count per vertical | One process | Two apps |
| Shared code | `demo_common` | `web-shared` |
| Settings take effect | At startup | At build time or dev server start, for `NEXT_PUBLIC_` values |

**What the API side owns.** Inside the single process are two mock backends, two agent configs (`agent_config.py`), the vertical's own routes and presentation extensions, and the merchant router under `/api/merchant`. Both backends load their fixtures from the vertical's `data/` folder. Sessions, carts and staged changes stay in that one process's memory, in `demo_common`, which is why the examples run one worker.

**What the web side owns.** Session, streaming and rendering plumbing is written once, in `web-shared`. Each app adds its own components on top. Its `components/generative/` folder has one entry per presentation tool, and the app's `lib/types.ts` types those entries. The payload schemas behind them are in `shopping_agent/tools/presentation.py` and `merchant_agent/tools/presentation.py`. The four frontends are therefore four builds of the same schemas, and the frontend of a deployment counts as a fifth.

**How the two sides meet.** `NEXT_PUBLIC_API_URL` tells a web app where to send its requests. It defaults to `http://localhost:<API_PORT>`, and the launcher script `run_demo.py` points it at whichever port the API came up on.